**Waiting for uploads and Skills to leave beta**

Kwame's engineering lead allows only generally available APIs in the team's document-processing service, so his C# prototype for uploading files and managing reusable Skills sat on a branch for weeks.

Version 12.41.0 (2026-08-19) of the Anthropic C# SDK removed that obstacle: it brought the Files API and the Skills API to general availability (GA). Kwame upgrades to 12.41.0 or later and uses the non-beta services `client.Files` and `client.Skills` in place of `client.Beta.Files` and `client.Beta.Skills`.

The same release added the computer use and browser use toolsets. It also added client helpers for accessing the workspace ID in response headers, which Kwame can use in place of reading that header value by hand in his logging code.